**`cited_text` and output tokens**

`cited_text` is not counted toward output tokens. The field belongs to `search_result_location` citations, which the Claude Messages API returns when citations are enabled on `search_result` blocks, the content blocks that carry your own text with a source and title. It holds the full text of the cited blocks joined together. A citation of a long text block therefore returns a long `cited_text` string, and that string is still left out of the output token count.